Averaging 4 or above on a rating scale such as 1–5 is the aim when human reviewers grade the reasons Claude gives for sending a support ticket where it did. The raters judge whether each explanation is of good quality and relevant to the routing decision. In the success criteria for LLM-based ticket routing, this evaluation is the explainability score.